**BetaComplianceReviewContentUnavailableReason**

`BetaComplianceReviewContentUnavailableReason` belongs to Anthropic's beta Compliance review API, through which an organization can get messages that Anthropic flagged for it to review. The type explains why a message's content isn't returned. It is a union with two members:

```
BetaComplianceReviewContentUnavailableReason = BetaComplianceReviewContentNotCaptured or BetaComplianceReviewStoredCopyUnavailable
```

A value is therefore either `BetaComplianceReviewContentNotCaptured` or `BetaComplianceReviewStoredCopyUnavailable`.